# ChatClient and CommandChannel Compared (Zoom Video SDK for Web)

Two of the feature clients in the Zoom Video SDK for Web share method names. Both `ChatClient` and `CommandChannel` offer `send` and `sendToUser`. They are documented in the API reference of the video-sdk skill, part of the partner-built Zoom plugin in `anthropics/knowledge-work-plugins`, as Level 2 feature clients alongside `RecordingClient`, `LiveTranscriptionClient`, `LiveStreamClient` and `SubsessionClient`.

| | `ChatClient` | `CommandChannel` |
|---|---|---|
| Send to all | `send(message)` | `send(text)` |
| Send to one user | `sendToUser(userId, message)` | `sendToUser(userId, text)` |
| Send a file | `sendFile(file, receiverId)` | not listed |
| Download a file | `downloadFile(fileUrl, options)` | not listed |
| Receive event | `chat-on-message` | `command-channel-message` |
| Receive payload | `ChatMessage` | `{senderId, senderName, text, timestamp}` |
| Second event | `chat-privilege-change` | `command-channel-status` |
| Second payload | `{chatPrivilege}` | `ConnectionState` |

**What matches.** Each client can address everyone or a single user, and in the single-user form the user ID comes first. All six methods in the table return `ExecutedResult`. That holds for the listed methods of every feature client, apart from `SubsessionClient.getSubsessionList()`, whose return type is `Subsession[]`.

**What differs.** File handling belongs to chat alone. The content parameter is called `message` in chat and `text` in the command channel. An incoming chat message arrives as a named type, `ChatMessage`, whereas an incoming command arrives as an object with four fields covering the sender's ID, the sender's name, the text and a timestamp. The second events also report different things: chat announces a changed privilege, and the command channel reports its status.